A script launched by Claude Code's Bash tool or by a hook command can link back to the session that ran it, provided it knows the `session_` identifier shown in that session's `claude.ai/code` URL. While a Remote Control connection is active, Claude Code v2.1.199 or later supplies that identifier automatically in `CLAUDE_CODE_BRIDGE_SESSION_ID`. Because the variable disappears when the connection ends, a script cannot count on it always being set. A script running in a cloud session should read `CLAUDE_CODE_REMOTE_SESSION_ID` instead.